**I'm fairly new to all this and I've just added the Cloudflare connector to Claude. A friend told me it can draw a picture of my Worker and let me poke at my database. Is that true?**

Your friend is right. The Cloudflare connector for Claude includes interactive apps, and two of their jobs match what you heard. One draws a diagram of your Worker, the Cloudflare resource of that name in your account. The other lets you query your D1 databases, D1 being one of the Cloudflare database resources the connector can reach. These apps sit alongside the connector's broader ability to search the Cloudflare API and docs and to read, create, update or delete resources such as DNS, R2 and KV.